Facing a long new AI statute, a compliance lead named Rosalind notices passages about unfair treatment of customers that sound like rules her team already follows. She asks whether every page means new work.

The reg-gap-analysis skill, part of the ai-governance-legal plugin in Anthropic's claude-for-legal repository, asks the same thing during scoping: "What's actually new?" It observes that some "new" AI laws largely restate existing legal principles, such as consumer protection, anti-discrimination and sectoral risk management, and apply them to AI. Others create genuinely new obligations.

Because of that split, the skill tells Claude to identify the delta, the difference from what the company already does, and not the full text of the law. For Rosalind, requirements that her team already meets would belong under already compliant in the remediation plan, apart from the gaps that need action.